Ravi recently became a maintainer, and a stranger's contribution is sitting in the queue with all its automation waiting. He needs to know what to look at and in which order to act.

The contributing guide for Claude Code Action, in anthropics/claude-code-action, has steps for pull requests from forks whose author does not have write access. Review comes first. Ravi reads the changes, including any to workflow files and test scripts. After that review he selects **Approve and run**, which starts every waiting workflow on the pull request.

One approval may not cover the whole life of the pull request, because new commits can need a new approval. If the contributor pushes a follow-up fix and the workflows are waiting again, Ravi may have to approve once more.